Requests to `/v1/agents`, `/v1/sessions` and `/v1/environments` fall under two data handling limits. First, they lack HIPAA eligibility, and this holds across every sub-feature of Claude Managed Agents (beta). Second, they are not eligible for zero data retention (ZDR) unless the deployment is self-hosted Managed Agents under Legacy ZDR. A session keeps state, so its transcript stays stored until the developer deletes it. Both limits apply to multiagent orchestration, in which an agent works with other agents inside one session.